Five chat capabilities are available to an app built on the Zoom Meeting SDK: messaging everyone or particular users, receiving messages that arrive, formatting text with bold, italic, links and colors, handling file transfers, and supporting threaded conversations. The Windows chat example of the partner-built Zoom plugin for Claude, in anthropics/knowledge-work-plugins, attributes all five to a single interface named `IMeetingChatController`.